An operations engineer at a hotel chain is deploying a colleague's Node.js service that lists Zoom users, and he needs to know which settings to supply and which address the service will call. The service uses `ZoomS2SAuth`, the Server-to-Server OAuth token manager class from the Zoom plugin's authentication-flows guide in Anthropic's knowledge-work-plugins repository. Its usage example reads three environment variables:

```javascript
const zoom = new ZoomS2SAuth(
  process.env.ZOOM_ACCOUNT_ID,
  process.env.ZOOM_CLIENT_ID,
  process.env.ZOOM_CLIENT_SECRET
);

const users = await zoom.request('GET', '/users?page_size=300');
```

In both the Node.js and Python versions, `request` appends the given path to `https://api.zoom.us/v2`, so this call goes to `https://api.zoom.us/v2/users?page_size=300`. Each API call carries the header `Authorization: Bearer <token>`, where the token is the access token that the class obtained. He sets `ZOOM_ACCOUNT_ID`, `ZOOM_CLIENT_ID` and `ZOOM_CLIENT_SECRET` in the deployment.